**Q: Claude's desktop app on my Debian laptop says "Cowork requires hardware virtualization (KVM)". I figure there's a KVM package I'm missing. What do I apt install?**

No package fixes this particular message. It means hardware virtualization is turned off, and that switch lives in your machine's firmware settings. Turn it on there, then start the Claude desktop app again, since it checks Cowork's requirements only at launch.

Cowork handles longer agentic work, and in the Linux beta of the app it runs those tasks inside a virtual machine hosted with QEMU and KVM, which needs hardware virtualization. Missing packages produce a different message, "Cowork requires QEMU".